Streaming Manual Loop is the name of a pattern for hand-written agentic loops in the Anthropic TypeScript SDK. It combines `stream()` with `finalMessage()` inside a tool-use loop for the Claude API. `client.messages.stream()` supplies events as they are generated, and `finalMessage()` supplies the complete `Anthropic.Message`. The snippet shows those two calls alone, without tool definitions or the surrounding loop:

```typescript
const stream = client.messages.stream({
  model: "claude-opus-5-6",
  max_tokens: 64000,
  messages: [{ role: "user", content: "Analyze this problem" }],
});
stream.on("text", (delta) => process.stdout.write(delta));
const message = await stream.finalMessage();
```